"Expected: API returns 200 status with user data. Actual: Returns 401 with 'invalid token' message." This is the form Anthropic suggests for reporting a problem to an AI coding tool, with expected and actual behavior spelled out. Interface bugs call for similar precision plus a screenshot: "the button looks weird" should become "the login button extends 20 pixels beyond the container border on mobile screens." Both recommendations come from Anthropic's guide to scaling agentic coding.